**I'm new to API work. People say docs and tests "drift" at big companies. What does that mean, and why does it happen?**

Anthropic's case study on Postman describes the API lifecycle as manual and fragmented. A developer working with one endpoint typically has to write tests, generate documentation, update the OpenAPI spec, and keep all of it in sync with Git. Each of those is a separate task, and a change upstream can ripple through the others. Multiply that across thousands of endpoints at enterprise scale and the pieces stop agreeing with one another, which is the drift: documentation falls out of date, tests don't match, and standards get applied inconsistently.